**Claude Enterprise consumption levers**

Claude Enterprise gives admins five main levers for controlling and optimizing token consumption. They can set spend caps, configure role-based access controls (grouping users so that access and budgets are managed as a unit), educate users, choose the right model and effort level for each task, and measure what the organization's spend produces. Together these aim at getting the most value for the team while keeping usage predictable and within budget.